"Get help" is the route to support in Claude on the web for problems with Personal Finance, the beta on Pro, Max and Ultra plans in the US that links your financial accounts to Claude. Click your initials or name in the lower left corner, then click "Get help." Whatever the issue, don't share your bank login or full account numbers with anyone, and that includes Support.